**Checking a channel's connections in Claude Tag**

This Slack message asks Claude Tag which connections it has in the current channel:

```text
@Claude what can you access from this channel?
```

It is the check to run before setting up monitor or alert watching, which requires a Monitoring connection such as Datadog, Sentry or PagerDuty. When the answer shows that a needed connection is missing, an admin can add it to the channel.